A custom tool in Claude Managed Agents is what the launch-your-agent interview guide chooses for triggering something in the founder's own product or backend. The tool defines an `input_schema`, the founder's side executes it, and their app returns `user.custom_tool_result`. A custom skill covers a different need: a repeatable house format or procedure, such as a report template, triage checklist or brand voice. The guide has it authored immediately if it is small. Otherwise its outline goes into NEXT-DIRECTIONS, the list of planned later versions.